`invalid_grant` covers an expired refresh token in Sign in with Claude (beta), and it covers two user actions on claude.ai as well. A refresh sent with a token past its lifetime is rejected with this code, just like a refresh for a user who unlinked the app or clicked **Log out of all devices**. Because the code is shared, it doesn't say which event occurred. In each case the app regards the user as signed out.